Oyelaran has just written a weather tool for his MCP server and wants to try it with real arguments before wiring it into any client. Hand-writing JSON requests for each attempt is slow.

The Tools tab of the MCP Inspector web client does this work. It appears when the connected server has the `tools` capability. He starts the Inspector against his stdio server:

```bash
npx @modelcontextprotocol/inspector node build/index.js
```

Selecting a tool shows its description, its annotations and its input schema rendered as a form. He fills in the fields and clicks **Execute Tool**, and the result renders below, with structured content, embedded resources and images handled natively. The Inspector distinguishes legacy-era and modern-era connections. On a modern-era server, the same screen also shows mirrored `Mcp-Param-*` headers, excluded tools and distinct `-32602` error panels.